**Q: If our team reviews only the Admin Activity audit logs, will we see traffic to Claude Models on Google Cloud (Anthropic managed), such as prompts and batch jobs?**

No. The `claude.googleapis.com` service has two audit log types, Data Access and Admin Activity, and that traffic falls under Data Access. Data Access is the type that applies to a route unless it's documented otherwise, and it covers the Messages, message batches, models, files, and skills routes. `POST /v1/messages`, `POST /v1/messages/batches`, `GET /v1/models`, `POST /v1/files`, and `POST /v1/skills` are all in that group, whether the call reads or writes. Data Access logs also have to be turned on, so enable them before you rely on them for these calls.